Two friends studying engineering at different universities compare their campus Claude accounts over lunch. One can use something that the other cannot find anywhere, and the second student suspects that her account was set up incorrectly.

A difference like this can be deliberate. In Claude for Education, the user's organization, meaning the university, determines which Claude services and features are accessible in the account. The university may choose to limit certain functionality, so two students at two institutions can see different sets of features even though both use Claude for Education. To learn whether her university has limited the feature she is missing, the student can contact her university's administrator or administrators, whom Anthropic encourages users to approach with questions about their Claude for Education plan account.